A quality director is preparing for a morning meeting about bad bar stock. The records do not show every job that used the material, and a smaller suspect count would be easier to present. The NCR contract in Anthropic's claude-for-manufacturing plugin points the other way for a nonconformance report (NCR): where traceability is incomplete, scope widens and says why it widened. Narrowing scope to make the number look better is the failure mode it aims to prevent. If the widened number is still only what can be counted and the honest scope has no known upper bound, `qty_suspect_is_minimum` is true and every place the number is printed says "at least." The contract's example reads: "at least 660 (3 work orders x 220 ordered); other work orders on heat H-4140-2291 not yet ruled out".